A model reviewer knows that a spreadsheet can calculate without errors and still point at the wrong rows. She wants to know whether anyone tested the wiring. The dcf-model skill in Anthropic's financial-services repository tells Claude to spot-check formulas before delivering a discounted cash flow (DCF) model, after recalculation succeeds. Claude tests one free cash flow (FCF) formula to see whether it references the correct assumption rows. It changes the case selector, the cell holding 1, 2 or 3 for Bear, Base or Bull, to confirm that the consolidation column updates. That column pulls the chosen scenario's values with a formula such as `=INDEX(B10:D10, 1, $B$6)`. Claude also verifies that revenue formulas reference the consolidation column, as in `=D29*(1+$E$10)`, and do not use nested IF formulas.